**Is a `system.message` event a one-turn thing, and does it need a separate endpoint?**

*Halfway through a Claude Managed Agents session I want to tell the agent that the deploy branch changed. I assumed I'd have to repeat that note on every turn.*

No repetition is needed. A `system.message` event appends system-level context that applies to the current turn and to later ones. It has no endpoint of its own either: in the Managed Agents beta, it travels in the same SendEvents envelope as a `user.message`, inside the `events` array, with only the type changed:

```json
{
  "events": [
    {
      "type": "system.message",
      "content": [{ "type": "text", "text": "The deploy branch is now release-2." }]
    }
  ]
}
```

Only some models support it. Claude Opus 4.8 and later do, for example, while Claude Sonnet 5 does not, and the check looks at the agent's primary model only.